**Good response times, but most of the traffic never ran**

Sofia asked for 50 calls per second against her invoice-lookup MCP server. The latencies looked healthy, yet the server logs show far fewer calls than she expected.

This can happen in an MCP Inspector load test that uses `--load-rate`. A start slot is dropped when every worker is busy, so a server too slow for the target rate can report healthy latency while most of the planned load never ran. The Inspector writes a warning to stderr when fewer than 90% of `plannedStarts` were started. Sofia had passed `--quiet`, which drops that warning.

She has three fixes: raise `--load-concurrency` (the most calls in flight at once, default `10`), lower the rate, or switch to open loop with `--load-open-loop`.

```bash
mcp-inspector --cli <server> --method tools/call --tool-name search \
  --tool-arg query=mcp --load --load-rate 50 --load-concurrency 20
```